Full setup is the longer of the two paths offered by the litigation-legal plugin's `/cold-start-interview` skill, and the skill presents it as taking 15 minutes. On top of what the 2-minute quick setup captures, it adds the user's real severity × likelihood bands, an outside-counsel roster, privilege-log format, demand-letter templates and landscape notes. In-house users add their settlement-authority ladder, and solo users add fee economics. House brief style is drawn from a seed brief, an exemplar that the user provides.